# Practice problems: counting against Claude project tag limits

These exercises use the beta project tag endpoints of the Claude Admin API (beta header `ce-project-tags-2026-10-09`). A tag key is a category that an organization defines, and a tag is a project's value for one key.

**Problem 1.** A project has 13 tags on active tag keys and 3 on archived tag keys. Can Update Project Tags add one more?

*Answer:* Not by itself. A project may hold at most 16 tags after a request, and tags on archived keys are included, so the project is full at 13 + 3 = 16. The API can remove an archived key's value, which makes room.

**Problem 2.** For that same project, one request removes 2 archived-key tags and sets 2 new ones. How many tag keys does the request name, and what is the cap?

*Answer:* It names 4, because removals count. The cap is 64 tag keys in one request to set tags. The project ends with 16 tags, which is within its limit.

**Problem 3.** An organization has 60 active tag keys. How many more active keys fit?

*Answer:* Four. The organization limit is 64 active tag keys. It is a separate limit from the per-request cap that shares its number.

**Problem 4.** A tag key's list has 249,950 active values. Do 75 more fit?

*Answer:* Only 50 do, as a list tops out at 250,000 active values.

**Problem 5.** A job adds 120 values and then tags 450 projects. How many requests do those two steps make?

*Answer:* 570. Each request adds one value or names one project. All of them count toward the organization's Admin API rate limit, so the job's plan has to allow for that limit.